Two identically named installer files sit on Owen's laptop, one for x64 desktops and one for Arm devices, and both passed the `gpg` check. He can't remember which folder is which, or whether one is left over from last month.

A valid signature on the offline `.deb` of Claude Desktop on third-party (3P) doesn't tell him which package the file is. The package's own fields do:

```bash
dpkg-deb -f claude-desktop-offline.deb Version Architecture
```

Owen checks the output on two points. The version must be the one he expects, and it must end in `+offline`, which marks the offline package. The architecture must match the target devices: `amd64` for x64 devices and `arm64` for Arm devices. He runs this on the internet-connected computer after the signature check, before copying the file to the Ubuntu machines.